**"An agent should decide every step itself"**

*Someone holding that belief:* I thought good agent design meant routing everything through Claude. My shipping agent makes one Claude API call to turn JSON into CSV, another to find a rate by country code, and another to total the weights. Isn't that the point?

*Answer:* Those three steps need no model call. They are a format conversion, a lookup by key and arithmetic, and your application code can perform each one directly. For a multi-turn agent, the number of calls is often the dominant part of latency, since every call pays its own time to first token (TTFT). Moving these steps into code removes those calls. It also changes what the model sees or writes, so run your eval afterward.